Cloud cover changes through the night, and a stargazing app wants its Claude guide to stop recommending faint nebulae once the sky hazes over. The developer's TypeScript code rewrites the long opening instructions each time, which throws away the cached part of the request.

Prompt caching in the Claude API is a prefix match: a byte changed anywhere in the prefix invalidates everything after it. A mid-conversation system message avoids the edit. The top-level `system` prompt stays untouched, so the cached prefix survives, and the new instruction still carries operator authority.

```typescript
messages: [
  ...history,
  { role: "user", content: userMessage },
  { role: "system", content: "Haze has arrived - suggest only bright objects." },
],
```

The entry cannot be `messages[0]`; here it follows a user message and comes last, which is a valid position. Only models that support mid-conversation system messages accept it. Any other model rejects the request with a 400 error: `role 'system' is not supported on this model`.